Before anything else, a freelance event planner wants to know what she has to prepare on Asana's side so that Claude Code can reach her project boards. The Asana plugin for Claude Code lays this out in its `/asana-setup` command: connecting to Asana's V2 MCP server begins with creating an OAuth app, and this is done only once.

She opens the Asana developer console at https://app.asana.com/0/my-apps and creates a new app. Under **OAuth**, she adds this exact **Redirect URL**:

```
http://localhost:8080/callback
```

Then she copies two values from the app, the **Client ID** and the **Client Secret**. Both are needed in the next step, `claude mcp add`, where the Client ID follows the `--client-id` flag and the Client Secret is pasted at a hidden prompt in her terminal.